The AWS CLI command `aws configure export-credentials` helps when the SDK client for Claude Managed Agents on Amazon Bedrock (beta) cannot get your IAM role's credentials. It requires AWS CLI version 2 and, wrapped in `eval`, loads a named profile's credentials into the current shell:

```bash
eval "$(aws configure export-credentials --profile my-profile --format env)"
```

Put your own profile name in place of `my-profile`. Treat this as the fallback: upgrade to the latest SDK version first, and use the command only if the upgrade doesn't solve the problem.